**`ip_allowlist_too_many_changes`**

`ip_allowlist_too_many_changes` is an HTTP 400 error code from the Claude API's beta Replace IP Allowlist endpoint, `POST /v1/organizations/ip_allowlist`. It means the request adds and removes more ranges than one request is allowed to. The cap is 450 ranges, counting additions and removals together. A change larger than that has to be spread over several requests.